`BetaBrowserCoordinateTarget` is the object that the Claude beta Messages API uses for a point in the browser viewport. Its units are viewport pixels, the same frame as a full-viewport screenshot. The object has three fields: `type`, fixed to `"coordinate"`; `x`, the number of pixels from the viewport's left edge; and `y`, the number of pixels from its top edge. Both `x` and `y` have a minimum of 0.

```json
{ "type": "coordinate", "x": 640, "y": 360 }
```